# Why a script builds the dependency map in the Claude Code Migration Kit

The Claude Code Migration Kit, published in the GitHub repository anthropics/code-migration-kit-with-claude-code, collects prompts, templates and scripts for running large language migrations with Claude Code. Step 1 of its process is the prompt `prompts/01-dependency-map.md`. Nothing has to precede it, so it can start immediately. Its product is the dependency map, the file that orders all the migration work, and both the work manifest and the rulebook's package map are fed by it.

The prompt rules out having agents read files and report their imports. Its reasoning is that "you get a different map every run, and you can't verify a nondeterministic artifact." Claude is told instead to write a deterministic script that parses the project's imports, include directives or build files and emits one edge per line.

Only files inside the repository belong in the graph. Third-party, vendored and generated code produces no edges, and leaving it out is not counted as a miss. Before the script runs on everything, it is tried on five files and its output is checked by hand. It must stay fast, since it will be re-run constantly. The script is committed and the map goes to a known path.

Analysis of the graph also belongs to the script and is not left to judgment. The script computes a topological migration order, which begins with files that have no in-repo dependencies and works upward. It also computes the strongly connected components, meaning groups of files that can all reach one another through dependency edges. Any component holding more than one file is a cycle, and its files migrate together as a single batch.